Claude Tag direct messages (DMs) can be turned off for the whole organization, and an Owner is the role that does it. The choice is whether to allow or disable direct messages to Claude in Slack. When DMs are allowed, a one-to-one DM from a member with a connected Claude account runs on that member's own claude.ai account instead of a channel's setup. Claude Tag is part of the Team and Enterprise plans.